**Q: Which budget do the Claude Tag rate-limit headers report on, and do failed calls include them?**

They report on the budget that the request was checked against: reads for a `GET`, changes for a `POST` or `DELETE`. After that check, a response from the Claude Tag API (beta, Claude Enterprise only) carries these headers whatever its status:

* `anthropic-ratelimit-requests-limit`
* `anthropic-ratelimit-requests-remaining`
* `anthropic-ratelimit-requests-reset`

A failed call therefore includes them only if it got as far as the check. All three are absent when the request is refused earlier, for example when the key, scope or headers are wrong, when your organization doesn't have the API and every request returns `404`, or when it gets an access error because it isn't enabled for changes or has a restricted compliance configuration.